**Where the community-built C# client went**

Before the official Anthropic SDK for C# took over the `Anthropic` name on NuGet with version 10, a community-built client from tryAGI was published under it, in releases numbered 3.X and lower. A developer who finds one of those old versions in a C# project is looking at community code and not at the official SDK. That client's new home on NuGet is the package `tryAGI.Anthropic`.